**On GKE 1.37.2-gke.1325000, Helm manifest still says `v1alpha1`. Just run the `v1beta1` move now?**

No. For self-hosted Claude Managed Agents on GKE 1.37.2-gke.1325000 or later, the move is the wrong first step. From that version on, GKE removes the Agent Sandbox add-on's `v1alpha1` API, and without the move to `v1beta1` no sandbox starts. When either check still shows `v1alpha1` on such a cluster, follow the procedure for recovering the cluster, and don't begin with the move.

The two checks are the stored versions of the Agent Sandbox CRDs and the API version of the `SandboxTemplate` object in each environment's Helm manifest. Holding upgrades and then moving is the path for clusters on versions earlier than 1.37.2-gke.1325000.